Hashing the message first works for one of two signatures and not the other, and a developer at a weather data service cannot see why her verifier treats them differently.

She is checking checkpoints, the signed statements from the Access Transparency transparency log (beta) in the Claude Platform Compliance API. The signature's form follows the `algorithm` value of the key that made it, as listed by `GET /v1/compliance/transparency_log/keys`:

- `ecdsa_p256_sha256` means an ECDSA P-256 signature, encoded as ASN.1 DER, over the SHA-256 of the note body.
- `ml_dsa_65` means an ML-DSA-65 signature (FIPS 204) over the note body itself, with an empty context string.

The note body is every byte before the blank line, including its trailing newline. Her code should look up the key by `key_hash`, read `algorithm`, and branch on it. A key whose algorithm the verifier does not support is skipped.